**Q: Pros and cons of extended thinking in the Claude API?**

Extended thinking, the feature that lets Claude reason through a problem before giving its final response, has three key benefits:

- Better reasoning capabilities on complex tasks.
- Increased accuracy on difficult problems.
- Transparency into Claude's thought process, since you can see the reasoning.

Three trade-offs come with it:

- Costs are higher, because you pay for the thinking tokens.
- Latency increases, because thinking takes time.
- Response handling in your code gets more complex, because the assistant message contains a thinking block followed by a text block instead of a simple text block.

Because of the cost and latency, it is best used judiciously, on tasks that need the extra reasoning.